Thinking that a developer never sees still uses up the output allowance of a Claude Opus 5.6 request. Two starting figures account for this. Agentic coding gets the model's ceiling of 128,000 tokens, and other kinds of work at `xhigh` or `max` effort (the top token-spending levels) start from 64,000. Responses with such high limits should be streamed. The Messages API field that holds the number is `max_tokens`.